**My plan for lowering our Claude API spend is to work through every cost tip I can find, top to bottom. Sound reasonable?**

Profile the workload first. The shape of your traffic decides which cost levers pay off, and a list of what exists can't tell you that shape. There are two ways to build the token profile. The preferred one is to measure it with the Usage and Cost Analytics API, which reports real numbers when your organization's access allows it. The fallback is to estimate it by reading the code that builds your requests: system prompt size, tool schemas, loop depth, output length. With either profile in hand, choose the levers that match where your tokens actually go.